**Q: What will engineers ask first when we launch Claude Code? I'd like to have the answer prepared.**

Expect "Where does my code go?" to be the first reply. Anthropic's Claude Code communications kit, which supplies draft launch messages, lists a security or data-handling link among the things to have ready before you send anything. That link can be Anthropic's Data Usage page or your company's internal equivalent.

The kit's standard announcement already has a place for it. The email version has a "Where your code goes" paragraph that ends with `[Data Usage]` and `[Security]` placeholders, and the Slack/Teams version has a `[Data usage →]` placeholder. Fill those in with working links so that the question is answered before anyone has to ask.